**Question (new to agents):** I gave my refund tool fields for amount, customer account and approver name. Too many? I use async tools on the Claude Messages API, so slow calls get `status: "running"` first and their real result later.

**Answer:** One field is enough. Let `issue_refund` take only the refund's ID. The function behind the tool looks up that refund's approval in your own records, and when there's none, it returns a result with `status: "failed"`. In Python, with `approvals` and `pay_out` standing for your own code:

```python
def issue_refund(refund_id):
    if refund_id not in approvals:
        return "failed", "No approval found for this refund."
    return pay_out(refund_id)
```

Put `"failed"` in the `status` field of the `tool_result` block, and leave `is_error` off, because a block can't have both.